**Q: Estimating costs for our retry step. I put zero for cache writes when we resend refused Claude batch items, figuring fallback credit covers that. Sound right?**

No, that line needs a real number. A refusal in a Claude Message Batch, meaning a `succeeded` result with the stop reason `refusal`, comes with no credit token, so there is no fallback credit to apply to the retry. When you resend the request to another model, the retry pays to write any prompt cache again. The credit is missing from the batch refusal itself, so resending directly instead of in a second batch doesn't produce one. If the refused requests use caching, include their cache writes in your estimate.